**`plugin_ids` in `updated_fields`**

`plugin_ids` is the name that `ccr_agent_proxy_profile_updated` lists in `updated_fields` when a Claude Tag Bundle's plugins change. The same Activity Feed event details the change in `plugin_ids_added` and `plugin_ids_removed`, and each of those fields holds up to 100 plugins. Check `plugin_ids_incomplete` as well: an event with no value for it doesn't name the plugins that changed. The Claude Tag API is a beta that's available only to Claude Enterprise organizations.